**How `get_forecast` works in the MCP Python weather server**

`get_forecast` is one of two tools in the Model Context Protocol (MCP) Python weather server tutorial. It takes the National Weather Service points response for a location, reads the forecast URL from `properties.forecast`, fetches that URL with the helper `make_nws_request`, and keeps only the next 5 periods. If the URL, the forecast data or the periods are missing, it raises a `ToolError`.

```python
forecast_url = (points_data or {}).get("properties", {}).get("forecast")
if not forecast_url:
    raise ToolError("Unable to fetch forecast data for this location.")

forecast_data = await make_nws_request(forecast_url)
if not forecast_data:
    raise ToolError("Unable to fetch detailed forecast.")

periods = forecast_data["properties"]["periods"][:5]
if not periods:
    raise ToolError("No forecast periods available.")
```